# Decision guide: which Claude Code permission key controls file access?

Three keys under `permissions` in Claude Code's settings shape what Claude can reach. All three are unset by default and valid in user, project, local or managed settings.

**You want to block specific tool uses or paths.** Choose `permissions.deny`, an array of permission rule strings such as `Read(./.env)`. If the rule is only needed for one session, pass `--disallowedTools`, which adds deny rules on top of the key.

**You want Claude to reach a folder outside the one you started in.** Choose `permissions.additionalDirectories`, for example `{"permissions": {"additionalDirectories": ["../docs/"]}}`. Each path in the array becomes an additional working directory, although most `.claude/` configuration there is not discovered. Entries in a project's `.claude/settings.json` wait for you to accept the workspace trust dialog, as `allow` rules do, and project and local entries have limits on the sandbox write access they grant. The one-session equivalents are `--add-dir` and `/add-dir`.

**You want everything outside the working directories closed to the file tools.** Choose `permissions.blockReadsOutsideWorkingDirectories`, available from Claude Code v2.1.257. It denies `Read`, `Grep`, `Glob` and `LSP` calls on outside paths in all permission modes, including `bypassPermissions`, and Claude is told to ask you to run `/add-dir`. It does not refuse shell commands in the same way.

**You want the operating system to enforce a file restriction.** Enable the sandbox. Read and Edit deny rules reach the built-in file tools and some Bash commands, such as `cat .env`. A script that opens files itself, or a command like `grep -r pattern .` that never names the files it reads, can still access matching files unless the sandbox blocks it.